The Justworks Official MCP Server, also called Justworks MCP in its Claude marketplace listing, gives HR admins access to several kinds of records from a connected Justworks account. These are member rosters, payroll history, paystubs, time-off balances, time-off requests, and deduction information. Admins reach all of them from within Claude after connecting the account.